**Q: I passed something to `--json-schema` that parses fine as JSON, yet Claude Code rejects it. Isn't valid JSON enough?**

No. Claude Code's `--json-schema` flag requires a valid JSON Schema, which is a stricter condition than well-formed JSON. JSON Schema is a format for describing the structure that JSON data must have, and a value can parse as JSON while still breaking that format's rules. An invalid schema produces this command-line error:

```
Error: --json-schema is not a valid JSON Schema
```

The message is about the value given to the flag, not about your prompt. Check that value against JSON Schema rules, correct it, and run the `claude` command again.